**One `mcp-proxy` image, two services**

`us-docker.pkg.dev/anthropic-public-registry/images/mcp-proxy` is the image behind both `setup` and `mcp-proxy` in the programmatic-access compose file for MCP tunnels on Claude Platform (research preview). Each service pins it to the same SHA-256 digest. `setup`, the provisioning service, stands apart through its entrypoint, a `/data` mount with no `:ro` suffix, and membership in the `setup` profile.

```yaml
setup:
  image: us-docker.pkg.dev/anthropic-public-registry/images/mcp-proxy@sha256:d243d30642d39857a0579e465cb3b9bf3ae7c1141e83143bb6856777a31467a5
  entrypoint: ["/setup"]
  volumes:
    - ./data:/data
  profiles: ["setup"]
```